A hand-written tool-use loop in Go has to send Claude's previous reply back with the next request. The reply arrives as a `Message`, while the history is a slice of `MessageParam`, so the two types need converting. The Anthropic Go SDK does this in one call with `ToParam()` on the response. Append its result before handling the tool calls, then add the tool results afterward.

```go
var messages []anthropic.MessageParam
// resp is the Message returned by client.Messages.New
messages = append(messages, resp.ToParam())
// process tool calls next
```